**Q: I'm reviewing the Voltn connector before my team uses it with Claude. What are the tool names for rearranging files and checking what has happened to them?**

For organizing content, the tools listed for the Voltn connector include `create_folder`, `create_upload_link`, `copy`, `move` and `rename`. For tracking activity and history, they include `file_activity`, `folder_activity` and `list_versions`. All eight names come from the Claude marketplace listing for Voltn, a European file sharing and collaboration platform. The same listing says the connector can show the full activity of a file or folder and its version history, and it states that the connector never deletes files or folders.